Which offering fits depends on where the data should live and who should review it. One organization wants to supply the storage itself and have its own people do the review, and for that Claude Platform has Enterprise Frontier Safeguards (EFS). Another is content with Anthropic-managed storage and only wants to turn off Anthropic Human Review, in which Anthropic staff can examine automated safety findings. Its option is Enterprise Data Controls, a beta feature on Claude Platform.